`{"type": "mcp_toolset", "mcp_server_name": "example-mcp"}` is the smallest toolset that the beta MCP connector in Claude's Messages API uses. Placed in the `tools` array, it switches on all tools of the Model Context Protocol (MCP) server named `example-mcp`, each with default configuration. Narrower setups exist too: the connector can allowlist specific tools, denylist unwanted tools, or apply custom settings to individual tools.

```python
tools=[{"type": "mcp_toolset", "mcp_server_name": "example-mcp"}]
```

The line above is the argument as written for the Python SDK's `client.beta.messages.create`.